**Q: I write backend code for a living and I'm wary of management quotes. Did any working developer say what Claude Code handled on the Medgate project?**

One did. Anthropic's case study on Medgate, the telemedicine provider operating in Switzerland and Germany, quotes an unnamed senior developer about the three-month Claude Code pilot: "Claude Code understands our healthcare domain complexity. It generates compliant code, handles medical data validation, and even suggests appropriate error handling for patient-critical scenarios." The developer credits the tool with three specific things: producing compliant code, handling the validation of medical data, and proposing error handling for situations that are critical to patients. These are that developer's observations from the pilot.